A logistics company is wiring up its first route-analysis agent. The agent is defined, but starting a run demands an ID for the place where it works, and the developer has none yet.

That place is an environment in Claude Managed Agents (beta), and every CreateSession request requires an `environment_id`. The CreateEnvironment request body has a required `name`, an optional `description`, `metadata` key-value pairs, and a `config` object. Within `config`, `type` is `cloud` or `self_hosted`, `networking.type` is `unrestricted` or `limited`, and `packages` is an object. The `networking` value is a union type, so the SDK types give each variant's exact shape.

```json
{
  "name": "route-analysis",
  "description": "Environment for route analysis runs",
  "config": {
    "type": "cloud",
    "networking": { "type": "unrestricted" },
    "packages": { }
  },
  "metadata": { "team": "ops" }
}
```

The Python and TypeScript method is `client.beta.environments.create`, and Go uses `client.Beta.Environments.New`.